**I like looking back at old price moves. Can Claude with CoinGecko tell me what a coin was worth on some day in the past, or is it only current numbers?**

It handles past prices as well as current ones. The CoinGecko connector for Claude offers two ways to look back. One is to chart a coin's price history over any date range, which suits questions about how a price moved across a period. The other is to look up what a coin traded at on a specific past day, which suits a question about one date. Both are described in the connector's Claude marketplace listing, alongside its real-time prices.